**When I register our own cloud bucket with the Claude API, it gets verified as part of that call and is ready to go, right?**

No, registering and verifying are separate steps. Create External Storage, one of the Claude API's beta Organization endpoints, registers a bucket in the organization's own cloud account:

```
POST /v1/organizations/external_storage
```

That call saves the bucket as `pending_configuration`. Verification takes place when the storage is activated, which has its own endpoint:

```
POST /v1/organizations/external_storage/{external_storage_id}/activate
```

Activate External Storage verifies pending storage and makes it available. A bucket that you have only created is therefore on record in the `pending_configuration` status but not yet verified.